**Reference: the Floot plugin's tools, compared by area**

Floot, a Claude marketplace plugin for building and hosting websites and mobile apps, lists its tools by name. The table sorts those names into four areas.

| Area | Tools |
|---|---|
| Projects, files and code | `create_project`, `list_projects`, `list_files`, `edit_file`, `copy_file`, `delete_file`, `apply_patch`, `add_dependency` |
| Database and resources | `execute_sql`, `query_database`, `pull_database_schema`, `provision_resource` |
| Preview, publishing and status | `get_preview_url`, `navigate_preview`, `publish_app`, `get_publish_status`, `get_job_status`, `get_logs`, `cancel_request` |
| Other | `fetch`, `generate_image`, `get_current_context`, `get_guide`, `get_guides` |

The first area is the largest of the four, with eight tools. Two of them name projects (`create_project` and `list_projects`), four name files (`list_files`, `edit_file`, `copy_file` and `delete_file`), and the remaining two are `apply_patch` and `add_dependency`.

Four tools make up the smallest area. Three of them refer to SQL or the database, and the fourth is `provision_resource`.

Preview, publishing and status account for seven tools. One pair concerns the preview (`get_preview_url` and `navigate_preview`) and another pair concerns publishing (`publish_app` and `get_publish_status`). The other three are `get_job_status`, `get_logs` and `cancel_request`.

Five tools fall outside those areas. Two have nearly the same name and are easy to confuse: the singular `get_guide` and the plural `get_guides` are separate entries in Floot's tool list. Alongside them are `fetch`, `generate_image` and `get_current_context`.